**Calling Claude with Apple's session API**

A Swift developer who already talks to Apple's on-device model through `LanguageModelSession` can reach Claude, running server-side, with that same API. Calls to `respond(to:)` carry over, and so do streamed responses, guided generation and tool calling. This works because Claude is made to conform to `LanguageModel`, a protocol of Apple's Foundation Models framework. The Anthropic package that supplies the conformance is Claude for Foundation Models, whose Swift name is `ClaudeForFoundationModels`. It is a beta built against the OS 27 betas, and API changes are possible until general availability.